**What happens to my audio after dictation on Claude Mobile?**

*I always assumed that when I speak a prompt into the Claude app, the recording of my voice gets stored alongside the chat. Is that right?*

By default, no. When you use dictation in Claude for iOS or Claude for Android, Anthropic converts your speech to text and then deletes the audio recording. What remains is the prompt itself, saved as text in your chat history, so the words you spoke are kept even though the audio is not. Deletion is the default rather than the only option: on the Free, Pro, Max, and Ultra plans, you can choose to share your dictation recordings to help Anthropic improve dictation and voice mode.